**Q: I've built MCP transports for a while and the old SHOULD wording on server requests never broke anything for me. What harm was it doing?**

SEP-2260, the Model Context Protocol proposal created 2026-02-16, named two harms when it rejected keeping that wording. The ambiguous **SHOULD** blocks future transport implementations, and it leaves implementers uncertain whether standalone server-initiated requests are supported at all. Those are `roots/list`, `sampling/createMessage` and `elicitation/create` requests sent with no originating client request. The optional GET stream in Streamable HTTP allowed unsolicited requests, yet server authors could not rely on it. Requiring an association with a client request simplifies request correlation and lifecycle management for transports, with `ping` excepted. SEP-2260 is a Final historical record, and the current MCP specification governs.